Suppose an integration reuses its `sk-ant-api03-...` Developer API key against Anthropic's Compliance API, or forgets the key entirely. The organization settings endpoint, `GET /v1/compliance/organizations/{organization_id}/settings`, and the Security posture endpoint, `GET /v1/compliance/organizations/{organization_id}/security_posture`, turn the call away with 401 `authentication_error`. Elsewhere the rejection looks like a missing resource. Because the key is neither an `sk-ant-api01-...` Compliance Access Key nor an `sk-ant-admin01-...` Console Admin API key, the response is a 404 of type `not_found_error` whose whole message is `Not found`.